**Q: My agent's tools need to run inside our own VPC. I assumed Claude Managed Agents only executes them in a container it provisions. Is that a dead end?**

No. Claude Managed Agents (beta) supports self-hosted sandboxes, which run tool execution in your own infrastructure or VPC. Three pieces are involved.

The first is an environment whose config marks it as self-hosted:

```
config:{type:"self_hosted"}
```

The second is the `ANTHROPIC_ENVIRONMENT_KEY`. The third is a worker that you run on your side, either through the SDK with `EnvironmentWorker.run()` or from the `ant` CLI:

```
ant beta:worker poll
```

What moves to your infrastructure is tool execution, such as bash commands and file operations. The agent loop runs on Anthropic's orchestration layer.